**Q: Added the claude.ai version of my `claude-community` plugin. Claude Code lists it as not loaded. What's left?**

The old copy from the deprecated `claude-community` marketplace still needs to be disabled. Run this in your shell so that your next Claude Code session loads the claude.ai copy:

```
claude plugin disable <plugin>@claude-community
```

If the plugin was installed at project scope, run the command inside the project and add `--scope local`, which disables it for you alone:

```
claude plugin disable <plugin>@claude-community --scope local
```

The same disable command is the last step when your replacement came from the official `claude-plugins-official` marketplace or from the author's own marketplace.